**Q: I'm new to this. Are the files Claude makes with its document Skills just rough drafts, or could they go into a business meeting?**

The Claude Cookbook notebook "Claude Skills for financial applications" (October 15, 2025) describes the quality as professional-grade and says the documents are immediately usable in business contexts. That description covers files generated with Claude's Excel, PowerPoint and PDF Skills, such as multi-sheet workbooks with formulas and charts, executive and investment committee presentations, and PDF reports.

The notebook's examples, run with `claude-sonnet-5-5` through the Anthropic Python SDK, state the desired look in the prompt. The pipeline's Excel prompt ends with "Professional formatting with headers and borders.", and its PowerPoint prompt asks for "Clean, data-focused design."